# One endpoint, several ratings: data eligibility on `/v1/messages`

The Claude Messages API serves many features through a single endpoint, `/v1/messages`, and Anthropic rates their data handling one feature at a time. One rating covers zero data retention (ZDR), under which prompts and responses are not stored at rest after the response is returned, except where needed to comply with law or combat misuse. It applies to both forms of ZDR: Legacy ZDR and Enterprise Frontier Safeguards (EFS) ZDR, which is in beta. The other rating covers HIPAA readiness, the arrangement for organizations that handle protected health information (PHI).

A standard call that generates a Claude response qualifies for Legacy ZDR, EFS ZDR and HIPAA readiness. Some features leave that standing intact. The 1M token context window and fine-grained tool streaming both qualify for the two forms of ZDR and for HIPAA readiness, so an organization under any of the three arrangements can use them within it.

Context editing, requested with `context_management`, keeps only part of that coverage. Its edits (tool use clearing and thinking clearing) are applied in real time, and it is eligible for both forms of ZDR. It is outside HIPAA readiness, so PHI should not be sent through it.

Two features on the same endpoint qualify for neither ZDR nor HIPAA readiness. The `code_execution` tool runs in persistent containers, which makes it stateful, and its container data is retained for up to 30 days. Message threads, requested with `thread`, are also rated No on both counts.

The URL of a request therefore does not settle its eligibility. The tools and parameters that the request includes have to be checked individually.